Each morning a greenhouse-management agent reads notes that it kept on earlier days and follows a packaged set of watering instructions. The developer, moving tool execution to her own server, begins writing a cron job to preserve those notes between containers.

The job is unnecessary. With a self-hosted sandbox in Claude Managed Agents (an environment with `config.type: "self_hosted"`), Anthropic stores the agent's skills and the contents of any attached memory stores. Both are copied into her sandbox for the session, and changes that the agent makes to memory sync back to Anthropic.

So she attaches the instructions as a skill, attaches the notes as a memory store, and treats the files in her container as per-session copies. Skills and memory contents therefore do not live only on her server, even though bash, file operations and code run there.